Arfiti is a plugin in the Claude marketplace, listed at claude.com/marketplace/plugins/arfiti, that puts the Arfiti finance system inside Claude. According to its listing, the plugin contains the Arfiti connector, an operating guide to the connector's tools, and the procedures that Arfiti's own agents follow. The listing also names financial reports, budgets, cost allocation, migration from another system and country setup as part of what it covers.